**Are the AI Fluency for Scientists lessons long lectures? I only get short gaps between experiments.**

No, they are short. Every lesson in AI Fluency for Scientists (beta), a Claude Academy course, takes between 2 and 7 minutes. Lesson 15, for instance, is listed at 5 minutes. Most of the lessons are also hands-on exercises that you carry out in Claude: in lesson 15 you paste prompts into a course chat, read what Claude sends back, and respond with your own feedback. Expect to have Claude open for most of the course.